**Setting up the link on the first day**

A newly hired field engineer wants Claude to answer questions from his employer's service manuals and tickets. The employer stores them in Motherboard, a service knowledge platform for field service teams. He opens the Motherboard connector in Claude and is asked for details he is not sure he has.

Two things are needed. First is the company's Motherboard workspace name, which is the first part of the Motherboard web address he uses at work. Second is his Motherboard account, which he signs in with after entering the workspace name. The connector requires a Motherboard account provided by his company, so if he has not been given one yet, he needs one from the company before he can connect. Once signed in, Claude has read-only access to the workspace under his account and role.